**I'm building the token endpoint for our model gateway. What does it need to return so a self-hosted Claude Managed Agents server keeps the token between calls?**

Give the server a lifetime in one of two places. Under the `oauth_exchange` supplier, the server exchanges your callback's assertion at the token endpoint for an access token. It can store that token if the endpoint's reply includes `expires_in` or the token itself has an `exp` claim. One of the two is enough.

With neither, the server still sends the token to the gateway, but it doesn't store it. It then asks for another token on every model call, so the symptom is repeated token requests instead of a refused token.